# Worked example: AD FS in front of a gateway for Claude Desktop on 3P

An administrator connects Claude Desktop on 3P to an inference gateway whose users authenticate with AD FS. The gateway validates tokens as an OAuth resource server.

**Is `inferenceGatewayOidc` the right key?** This object, available since 1.6889.0, describes an external identity provider and goes with `inferenceCredentialKind` set to `interactive`. If the gateway ran its own sign-in and served `<baseUrl>/.well-known/oauth-authorization-server`, the key would stay unset. This gateway does not, so the administrator sets it. The key is deprecated in favor of `inferenceIdpOidc`, but it keeps working and has no end date.

**Which token?** The default, `id_token`, has `clientId` as its audience (`aud`). An access token's audience must be the gateway, which is what a resource server calls for, so `bearerTokenType` becomes `access_token`.

**How is the audience named?** The `resource` string carries the access-token audience of the gateway or proxy, as an https URL or an AD FS relying-party identifier. It is valid only in `access_token` mode and only if the identity provider supports RFC 8707, which the administrator confirms first. An Entra ID setup would leave it unset.

The relying-party trust is identified by the plain name `llm-gateway`. Entered as is, that value has no scheme, so the app would send `https://llm-gateway`, which does not match. A GUID has the same problem. The fix is to add an `https://…` or `urn:…` identifier to the trust and enter it:

```json
{
  "inferenceCredentialKind": "interactive",
  "inferenceGatewayOidc": {
    "clientId": "<client-id>",
    "issuer": "https://<adfs-issuer>",
    "bearerTokenType": "access_token",
    "scopes": "<gateway-api-scope>",
    "resource": "urn:llm-gateway"
  }
}
```

Changing `resource` later requires users to sign in again.